Months ago, a genealogy website tried out an external encryption key on a trial Claude workspace. The workspace has since been archived, and the team assumes that `terraform destroy` will now clear the leftover key configuration.

Archiving doesn't free the key. With the Anthropic Terraform provider, destroying `anthropic_external_key` deletes the key configuration only while no workspace uses the key, and archived workspaces count. Attaching the key to a workspace is one-way, so the team can't detach it and try again.

What they can do is have Terraform stop managing it. They replace the resource with a `removed` block that contains this setting:

```hcl
lifecycle { destroy = false }
```

Terraform then lets go of the key without attempting the deletion. For future trials, the team treats attaching a key to any workspace as a decision that can't be undone.